# How to customize list navigation keys in Claude Code

**1. Learn the defaults.** Generic lists in Claude Code use the `Select` keybinding context. Down, J or Ctrl+N goes to the next option (`select:next`), and Up, K or Ctrl+P goes to the previous one (`select:previous`). PageUp and PageDown move by a page (`select:pageUp`, `select:pageDown`), while Home and End jump to the extremes (`select:first`, `select:last`). Enter runs `select:accept` and Escape runs `select:cancel`.

**2. Add a block.** Run `/keybindings` to create or open `~/.claude/keybindings.json`. Saved changes are picked up without a restart.

```json
{
  "bindings": [
    {
      "context": "Select",
      "bindings": {
        "ctrl+u": "select:pageUp",
        "ctrl+f": "select:pageDown",
        "ctrl+a": "select:first",
        "ctrl+e": "select:last"
      }
    }
  ]
}
```

**3. Know where each binding applies.** List panels such as `/skills`, `/mcp` and `/tasks` honor all four of these bindings. Most other lists honor your `select:first` and `select:last` bindings, and you page through their options with the PageUp and PageDown keys.

**4. Account for older versions.** Before v2.1.280, those other lists ignored Home, End and any `select:first` or `select:last` binding of yours. Before v2.1.283, paging in the `/mcp` tool list was fixed to PageUp and PageDown, whatever you had bound.

**5. Use the `Plugin` context for plugin operations.** The dialog for browsing, discovering and managing plugins has three actions of its own. Space runs `plugin:toggle` to toggle a plugin's selection, I runs `plugin:install` to install the selected plugins, and F runs `plugin:favorite`, which makes the selected plugin sort near the top of the Installed tab. Changes to those keys go in a block whose context is `Plugin`.